Seeing how a change behaves in an actual GitHub Actions workflow takes two things: a repository created for testing, and a workflow line that loads the action from the contributor's branch.

```yaml
uses: your-username/claude-code-action@your-branch
```

The contributor's username comes before the slash and the branch name follows the `@`. This is the method that the anthropics/claude-code-action repository recommends to people modifying Claude Code Action, the Claude Code action for GitHub pull requests and issues.